A member can reach a connector with a credential they connected themselves through their own consent flow, or with an organization-managed credential provisioned through the organization's identity provider, known as Enterprise Managed Auth. A Claude Enterprise organization can see how many distinct users relied on each kind through the Claude API's beta Get Connector Usage endpoint (`GET /v1/organizations/analytics/connectors`, `read:analytics` key). Self-connected use is counted in `individual_auth_distinct_user_count`. Organization-managed use, determined from the token record behind each request, is counted in `managed_auth_distinct_user_count`. Both are numbers or null.